**When my Claude Code workflow fans out, one agent starts right away and its siblings pause for a moment. Why, and can I turn it off?**

The pause is for prompt caching. When a fan-out starts several agents that share a prompt-cache prefix, Claude Code holds all but the first until that first agent's response begins. The others then read the cached prefix instead of each processing it uncached.

`CLAUDE_CODE_WORKFLOW_PREFIX_STAGGER_MS`, in Claude Code v2.1.229 or later, is the upper bound on that wait in milliseconds. The default is `5000`. To disable the wait:

```bash
export CLAUDE_CODE_WORKFLOW_PREFIX_STAGGER_MS=0
claude
```

When `DISABLE_PROMPT_CACHING` is set, agents never wait.